Non-streaming Claude Messages requests, those with `"stream": false` in the body, carry a client-side time limit in the curl examples for Google Cloud (Google managed) and Microsoft Foundry. Both platforms use the same value, 600, given through curl's `--max-time` flag, as in this Google managed call to `claude-opus-5-5`:

```bash
curl https://aiplatform.googleapis.com/v1/projects/$ANTHROPIC_VERTEX_PROJECT_ID/locations/global/publishers/anthropic/models/claude-opus-5-5:rawPredict \
    -H 'Content-Type: application/json' \
    -H "Authorization: Bearer $(gcloud auth application-default print-access-token)" \
    --max-time 600 \
    -d '{"anthropic_version": "2026-10-21", "max_tokens": 1024, "messages": [{"content": "Hello, world", "role": "user"}], "stream": false}'
```